The office manager at a moving company, who looks after its Claude-based inventory estimator, asks for click-by-click directions to put a tested Google Cloud Storage bucket to use. Enterprise Frontier Safeguards (EFS, in beta) handles this in the Claude Console, on the workspace's Data retention page:

1. Select the **Enterprise Frontier Safeguards** card.
2. Choose the bucket under **Sealed Safety Data storage**.
3. If **Safety Case and Transcript storage** appears, choose a bucket there. The same bucket is allowed.
4. Save the workspace.

Step 3 is mandatory on Claude Models on Google Cloud (Anthropic managed), where a save without that selection fails. On that platform, if the setting doesn't appear at all, contact your Anthropic account team before saving. Verify the Anthropic organization first, since the storage destination can't be deleted after the save.